An operations director at a chip manufacturer is drawing up a shortlist of service providers that work with Claude, and he wants to know whether one of Anthropic's recently announced partners serves his industry at all. HCLTech does. Anthropic's October 21, 2026 announcement, which named HCLTech a Global Premier Partner in the Claude Partner Network, listed semiconductor among the sectors for which HCLTech provides solutions. The full list was financial services, manufacturing, life sciences and healthcare, technology, semiconductor, telecom and media, retail and CPG (consumer packaged goods), and mobility and public services. His company falls under two entries, semiconductor and manufacturing. A colleague doing the same exercise for a retailer, a broadcaster or a public agency would also find a matching sector on HCLTech's list.